**Q: Vapi's Composer has over a hundred tools. Doesn't Claude have to load all those definitions into context on every turn?**

It doesn't. Composer, Vapi's Claude-powered agent for building voice agents through natural language, runs on more than 10 skills and a catalog of 100+ tools, according to the Claude case study on Vapi. Skills are folders of instructions, scripts and resources that Claude can use to specialize in particular tasks. Claude reaches the tool catalog through tool search rather than loading every definition upfront. With this approach, only the tools relevant to the current turn flow into context.